**How can I see what's attached to my Claude Managed Agents session from Python? All I have is the session object.**

The session object is enough. Pass its ID to the resources list method in the Python SDK, then read the entries from `data`:

```python
listed = client.beta.sessions.resources.list(session.id)
repo_resource_id = listed.data[0].id
print(repo_resource_id)  # "sesrsc_01ABC..."
```

Here `listed` holds the session's resources, such as the GitHub repositories mounted when the session was created. The expression `listed.data[0].id` picks out the ID of the first resource only, and the value looks like `sesrsc_01ABC...`. That ID is what you supply when you update a repository resource, for example to rotate its authorization token. GitHub access in Claude Managed Agents is in beta on every model.